**Q: What happens in the weekly prep brief if Common Room has nothing at all on a company I'm meeting?**

The briefing guide for the weekly-prep-brief skill in the Common Room plugin treats "No Common Room data" as an edge case with three steps. Claude is told to note the absence of data explicitly, so the rep knows about the gap. It then runs external web research. Finally, it recommends that the rep check with their team for offline context. All three steps belong to the same instruction, so the web research accompanies the explicit note and the recommendation and does not replace them.